A developer pastes Claude's Slack reply into a help request for Lucía, the admin: "That environment or repo isn't configured for Claude Code". This message, or a report from Claude that GitHub returned a 403, calls for three Claude Tag checks, in order.

1. **Connection.** At claude.ai/admin-settings/source-control, the GitHub organization that owns the repository must show **Connected** in the **GitHub** section.
2. **Reach.** In **Organization settings > Claude Tag**, Lucía opens the channel's page from the **Channels** tab under **Claude's access** and looks for the repository in its **Claude's access** table.
3. **Level.** If the 403 came on a push, pull request, or comment, the same table should not mark the repository **Read-only**.

A 403 that names a GitHub Actions operation is a different error and says nothing about repository access.